# Decision guide: when an input to RFQ intake is absent or doubtful

The intake form contract (version 7) in Anthropic's claude-for-manufacturing plugin tells the `customer-inquiry-intake` skill what to record when a request for quote, or the plant's own data, falls short. The right place depends on what is lacking.

**Is the drawing an image with no dimensions in text?**
Extract whatever is visible and mark the line for human review. A tolerance is never inferred from a drawing.

**Does a `specs` entry lack a `source_ref` or a `reading_basis`?**
Such an entry is not permitted. The first field cites where the value was found, and the second states how it was read; both must be present.

**Does the drawing show no revision, or is the revision in doubt?**
Enter it on the missing register, the form's list of fields never stated. The quote must say which revision it is priced to, and with none given nobody is able to.

**Has the customer mentioned a change still to come?**
This also goes on the missing register, as a risk to the revision being quoted, with the customer's own words as its source. The contract's example is "engineering may open up the bore in the next rev". A quote priced to a revision about to be replaced is priced to the wrong part.

**Is there no capability profile?**
The bid recommendation is then constraint-free, and `recommendation_reasoning` has to say so.

**Is there no cost history?**
Scoring uses capability and dates alone, and `recommendation_reasoning` states that too.

The last two cases differ from the drawing cases in form: they are caveats written in prose on the recommendation, not flags.